**How far does a Fable 5.1 or Mythos 5.1 advisor reach?**

*We standardized on the 5.1 models, sometimes as the one giving advice and sometimes as the one doing the work. What are the rules in each direction?*

The two roles have very different lists in the Claude API advisor tool (beta).

As the advisor (the `model` in the tool definition), `claude-mythos-5-1` and `claude-fable-5-1` work with every supported executor except `claude-fable-5-2` and `claude-mythos-5-2`, which return a 400.

As the executor (the request's top-level `model`), `claude-fable-5-1` and `claude-mythos-5-1` accept just four advisors: `claude-mythos-5-2`, `claude-fable-5-2`, `claude-mythos-5-1` and `claude-fable-5-1`. No Opus, Sonnet or Haiku model qualifies, nor do `claude-fable-5` and `claude-mythos-5`. The advisor must be at least as capable as the executor, and an invalid pairing returns `400 invalid_request_error`.